A grant-writing assistant needs a stricter tone. Its developer is about to register a second assistant with the new instructions and swap identifiers everywhere, worried that editing the original would disturb drafts in progress.

In Claude Managed Agents (beta), the way to change behavior is to update the existing agent, the saved configuration, with `POST /v1/agents/{id}`. An update that changes the agent bumps its version. Sessions, the individual runs, are affected as follows:

- Running sessions keep their pinned version, so drafts in progress continue under the old tone.
- New sessions get the latest version.
- New sessions that pass `{type: "agent", id, version}` use the version they name.

The stored ID stays valid, so nothing needs swapping. One exception applies: an agent managed with the CLI command `ant apply` is changed by editing its file and re-running that command.